A support engineer at a logistics firm receives a ticket with two identifiers pasted into it: one for a Claude Managed Agents session and one for a thread inside that session. Tomasz wants to pull up just that single thread rather than go through everything in the session.

For this, the Claude API's beta sessions API offers Get Session Thread. The request uses the GET method, and its path carries both identifiers, the session first and the thread second:

```
GET /v1/sessions/{session_id}/threads/{thread_id}
```

Tomasz replaces `{session_id}` and `{thread_id}` with the two values from the ticket. If he dropped the final segment, the path would become `/v1/sessions/{session_id}/threads`, which is the separate List Session Threads endpoint. Keeping `{thread_id}` in the path points the call at the one thread he cares about.